An engineer at a device maker has pages of technical specifications and earlier research data. He would like the study plan to reflect that material instead of a one-line product description, and he wonders when to hand it over.

The clinical-trial-protocol-skill from Anthropic's life-sciences repository calls this "Rich Initial Context Support". Users can provide substantial documentation, technical specifications or research data when initializing the intervention, which is Step 0, the step that collects device or drug information.

What he supplies is preserved in the file `intervention_metadata.json`, inside the skill's `waypoints/` directory, under the `initial_context` field. Later steps reference this context for more informed protocol development. The right moment to share his specifications is therefore the very start, while Step 0 is gathering information about the device.